**Once a workspace overrides one limiter in a model group, does it stop inheriting the rest of that group?**

No, inheritance works limiter by limiter. In the default response of the workspace endpoint of Claude's Rate Limits API (`/v1/organizations/workspaces/{workspace_id}/rate_limits`), a group's `limits[]` holds only the limiter types that the workspace overrides. Any type left out has no override and takes the organization's value.

```json
"limits": [
  { "type": "requests_per_minute", "value": 1000, "org_limit": 4000, "source": { "type": "workspace" } },
  { "type": "input_tokens_per_minute", "value": 500000, "org_limit": 10000000, "source": { "type": "workspace" } }
]
```

This group has workspace values for requests and input tokens. `output_tokens_per_minute` is not listed, so the workspace uses the organization's output token limit for that group.